Kenji's sync job matches the files his gardening-advice agent writes against the records his backend fetches afterward. He compares full container paths from the tool-call log with the paths the API returns, and nothing matches.

The two views name the same file differently. In Claude Managed Agents, a memory store is a container of text files that is mounted inside the agent's environment at `/mnt/memory/{store-name}`. In the Claude Cookbook shopping example of April 24, 2026, the agent wrote to `/mnt/memory/shopper-preferences/preferences.md`, and the API listing showed that file as `/preferences.md`, without the mount prefix. The listing came from the Python SDK:

```python
page = client.beta.memory_stores.memories.list(store.id, view="full")
for memory in page.data:
    if memory.type == "memory":
        print(memory.path)
```

Kenji can remove the mount path from the logged paths before comparing them with `memory.path`. Memory stores are in public beta, and the API may change before general availability.